An industrial-controls firm uses a Claude API agent to write the full reference manual for a firmware release. By the time the writing starts, the agent has spent many turns reading source files. A manual that stops short wastes an expensive run, and once in a while that happens even at the usual agentic limit.

The usual `max_tokens` for agentic work is 64,000, unless the target model's section of the Effort parameter documentation recommends a different value. Where a single cut-off attempt is costly, as here, the cap can go higher, up to the model's maximum output.

The developer looks up that maximum for the target model, raises `max_tokens` within it, and streams the response, as responses at 64,000 or above should be. A response that still ends with `stop_reason: "max_tokens"` is a failed attempt and should not be retried at the same cap.